Lena's team ships a dive-log app, and a GitHub Actions job asks Claude to write store release text whenever code lands on main. She wants to spell out which runs get in: this repository, this branch, this owner, and tokens meant for Anthropic.

With Workload Identity Federation (WIF), a run exchanges its GitHub identity token for a short-lived Anthropic access token to call the Claude API, and the federation rule's `match` object describes the acceptable tokens:

```json
"match": {
  "subject_prefix": "repo:your-org/your-repo:ref:refs/heads/main",
  "audience": "https://api.anthropic.com",
  "claims": {
    "repository_owner": "your-org"
  }
}
```

Here `subject_prefix` addresses the token's `sub` claim, which encodes repository and trigger. `audience` corresponds to `aud`, set when the token is requested. `claims` covers other values in the token, in this case the repository owner. The rule should match only the workflow runs Lena intends to trust.